Consider unauthenticated remote code execution in a service that faces the internet. Anyone can exploit it over the network without logging in, no victim has to do anything, no special conditions need to hold, and the attacker gains the ability to read data as well as change it. A finding that meets all of these criteria gets the Critical severity in Claude Security, the vulnerability scanning capability available in beta on Enterprise plans.